**Claude and Slack: Two Directions of Integration**

On October 1, 2025, Anthropic introduced two ways to use its assistant Claude with Slack. The two differ in where the user works. In the first, Claude is added directly to a Slack workspace, an arrangement called Claude in Slack. In the second, Slack is connected to the Claude apps through the Slack connector, which lets Claude search and reference relevant Slack messages while the user holds a conversation in Claude.

Claude in Slack brings along the capabilities a user already relies on in Claude. These include web search, document analysis and the user's existing connections, meaning the other tools already linked to Claude. As a result, Claude can draw context from docs, emails and any other connected tool while the user stays in Slack.

The Slack connector works in the opposite direction and makes the workspace a body of material for Claude to consult. Once Slack is connected, Claude searches the workspace's channels, its direct messages and its shared files, looking for context that improves responses and research.

Rob Seaman, Chief Product Officer of Slack at Salesforce, tied the integration to a broader change in how companies operate. "Every company is on its way to becoming an agentic enterprise, where AI agents work hand-in-hand with humans," he said. In his view, the partnership with Anthropic, which puts Claude into Slack and Slack context into Claude, accelerates that journey.